**Losses flow downward only**

Changing a message in a Claude API request never harms the cached tool definitions or system prompt, while changing a tool definition harms everything. The asymmetry comes from ordering. Prompt caching keeps separate tiers for tools, system and messages, in that sequence, and an edit reaches its own tier and the later ones only. A parameter change is therefore not always a total loss. This arrangement of three tiers is known as the invalidation hierarchy.